**Claude API calls vanished from our traces**

*We upgraded the `anthropic` Python SDK to 1.x last week. The app works fine, but our OpenTelemetry traces no longer show outgoing requests to Claude. No errors anywhere. I assumed HTTP instrumentation catches every request?*

It catches requests made through the library it patches. OpenTelemetry's `HTTPXClientInstrumentor`, from `opentelemetry.instrumentation.httpx`, patches `httpx`. The 0.x SDK sent its requests through `httpx`, while 1.x uses the fork `httpx2`, so that instrumentation silently stops seeing SDK traffic.

Sentry's `HttpxIntegration` has the same blind spot, as does other tracing or application performance monitoring (APM) instrumentation built on patching `httpx`. When inventorying a project for the 0.x to 1.x upgrade, search for `HTTPXClientInstrumentor`, `opentelemetry.instrumentation.httpx` and `HttpxIntegration`.